**Questions and answers on Perplexity's use of Claude**

These answers draw on Anthropic's customer story about Perplexity, a conversational answer engine.

**When did Perplexity begin offering Claude?**
Anthropic's story said Claude models had been available to power users' searches since Perplexity's launch. When newer Claude models reached the market, Claude 3.5 Sonnet included, Perplexity quickly updated its AI workflows to bring them in.

**Which cloud provider does Perplexity run on?**
Its infrastructure is built on AWS (Amazon Web Services). Databases and container services are examples of the core cloud services it takes from AWS, and Amazon Bedrock supplies its infrastructure for AI development.

**How fast was Claude 3 Haiku said to read?**
The story stated that Claude 3 Haiku needs less than 3 seconds to read a data-dense research paper that contains charts and graphs.

**What was the accuracy claim for Claude 3 Opus?**
Anthropic's story put Claude 3 Opus at 2x more accurate than Claude 2.1. It also said that Claude 3 Opus outperformed its peers on most of the common evaluation benchmarks for AI systems. The wording was "most" benchmarks, which is a narrower claim than all of them.

**How did Perplexity itself assess Claude's responses?**
Aarash Heydari, infrastructure engineer at Perplexity, commented at a time when the company offered Claude 3 Haiku, Claude 3 Opus and Claude 3.5 Sonnet. He credited Claude with a consistently remarkable capacity for reasoning and with well-balanced answers. On style, he said: "Our users like the tone in which Claude delivers responses."